# A planning conversation about self-hosted sandboxes

Two engineers are scoping a Managed Agents project on Claude Models on Google Cloud (Anthropic managed), the platform on Google Cloud that Anthropic operates.

**Priya:** I estimated one day for the self-hosted sandbox. We start `ant beta:worker` and we're done.

**Tom:** That command isn't supported on this platform, and the SDK worker helpers aren't either. Self-hosted sandboxes are in beta here, and the worker is code we write ourselves against the Environments Work endpoints.

**Priya:** Then I need to provision an environment key for it.

**Tom:** It doesn't use one. The worker authenticates with Google Cloud credentials. There's a second limit: sessions that run on that worker can't use memory stores, so the part of your design that reads from one has to change.

**Priya:** What about reaching our MCP server through an MCP tunnel?

**Tom:** MCP tunnels aren't supported here at all.

**Priya:** And Managed Agents webhooks?

**Tom:** Unconfirmed, meaning nobody has verified it either way. We look at the webhooks documentation page. Unless it names this platform, we mark them unconfirmed in the plan and test them before building on them.

**Priya:** Last item. I picked Claude Fable 5.2 because it has fast mode.

**Tom:** It does in Messages API requests, as do Claude Mythos 5.2 and Claude Opus 5.5. Within Managed Agents on this platform, Claude Opus 5.5 is the only model with fast mode. If the agent needs it, that decides the model.